# Annotated listing: a small probe program for the Claude API in Go

The function below makes two calls with the Anthropic Go SDK: one typed, one to a path for which the library defines no method. The numbered notes explain the marked lines.

```go
func probe() {
	client := anthropic.NewClient()

	var response *http.Response
	message, err := client.Messages.New(context.TODO(),
		anthropic.MessageNewParams{
			MaxTokens: 1024,
			Messages: []anthropic.MessageParam{
				anthropic.NewUserMessage(anthropic.NewTextBlock("Name a prime number.")),
			},
			Model: anthropic.ModelClaudeOpus5_6,
		},
		option.WithResponseInto(&response), // 1
	)
	if err != nil {
		panic(err)
	}
	fmt.Println(response.StatusCode, response.Header) // 2
	fmt.Printf("%+v\n", message.Content)

	params := map[string]any{"probe": true} // 3
	var result []byte                       // 4
	err = client.Post(context.Background(), "/unspecified", params, &result) // 5
	if err != nil {
		panic(err)
	}
}
```

1. This request option receives the address of an `*http.Response` variable and follows the params argument. It exposes the raw HTTP reply without giving up the parsed message.
2. Status code and headers are read after the error check, next to `message.Content`.
3. A map works here because `encoding/json` can serialize it. An `io.Reader`, a `[]byte` or a "...Params" struct from the library would be accepted too.
4. A byte slice is one permitted destination. The alternatives are an `*http.Response`, an object that `encoding/json` can deserialize, and a model defined in the library.
5. The argument order is context, path, parameters, pointer to the result, and the return value is an error. `"/unspecified"` stands in for the undocumented endpoint. `client.Get` and the other HTTP verb methods serve the same purpose, and client-level `RequestOptions` such as retries remain in force for all of them.